**Defaults, invitations and read-only mode in Claude Tag**

A Slack channel inherits its Claude Tag settings from its workspace and from the organization's Slack defaults, which an organization owner sets in claude.ai. The Claude Tag API (beta, for Claude Enterprise organizations only) changes the values that channels and workspaces store.

Inheritance is the mechanism behind an approved-channels policy. Inviting Claude to a public channel is open to any member. An organization that wants Claude only in approved channels therefore turns it on in those channels and makes the default off. Once the **Enable Claude Tag in Slack** default is off, a later invitation changes little: the new channel inherits the default, and Claude remains off there.

The switch is a one-time sequence of four steps. An owner first turns off Claude Tag read-only mode if it is on. The owner then disables **Enable Claude Tag in Slack** on the **Slack** page of Claude Tag settings in claude.ai. Third, the owner turns read-only mode on. Last comes an audit of all channels and workspaces, clearing `enabled` (`Enabled` in C# and Go) on every workspace and unapproved channel where `true` is stored.

Read-only mode restricts manual edits: it prevents people from turning Claude on by hand, and it stops most manual changes between version-control syncs. API requests still go through, so the clearing in the fourth step works with the mode already on.